The organization name at the bottom of the Verification Portal's sidebar tells you which Anthropic organization you're signed in to, and clicking it lets you pick a different one. Check it before linking a cloud account. The link is made from that current organization, and you can't move the account to another organization yourself afterward.